**`"requires_action"` as an idle stop reason (Managed Agents, Rust)**

`"requires_action"` is the one value of `idle.stop_reason.kind()` for which an event loop stays open after a `SessionStatusIdle` event. Any other kind ends the loop. `SessionStatusTerminated` ends it without any check. These rules apply to a Rust client that streams a session of Claude Managed Agents, the beta feature under `client.beta()`.

```rust
// Event = BetaManagedAgentsStreamSessionEvents
Event::SessionStatusIdle(idle) => {
    if idle.stop_reason.kind() != "requires_action" {
        println!("Stopped: {}", idle.stop_reason.kind());
        break;
    }
}
Event::SessionStatusTerminated(_) => break,
```